# Choosing an MCP Inspector client for load testing

The MCP Inspector (`@modelcontextprotocol/inspector`) is the reference developer tool for testing and debugging Model Context Protocol (MCP) servers, and load testing is one of its jobs. It can apply concurrent load, meaning many requests at the same time, and sustained load, meaning traffic kept up over a period. A load test can start from three places, so the choice depends on how you work.

**You want a graphical view in the browser.** Use the web client, which is the default mode and the richest surface:

```bash
npx @modelcontextprotocol/inspector
```

**You want the test inside a pipeline.** Use the CLI client, selected with `--cli`. It is scriptable and machine-readable, and it is meant for CI, shell pipelines and coding agents. Load testing in the Inspector comes with CI thresholds and baselines, which suits this kind of automated run.

**You want to connect once and keep working.** Use `mcpdo`, the connection client that the same package installs. It connects to a server a single time, keeps the connection open, and lets you run many commands against that named connection. Load tests can be driven from it as well. Keep in mind that `mcpdo` is experimental.

**You have no browser, or don't want one.** The TUI client (`--tui`) is the interactive terminal interface for that situation, but the three starting points for load tests are the web client, the CLI and `mcpdo`. For load work from a terminal, pick one of the last two.

All of these clients are built on the same shared core. The Inspector needs Node.js 22.23.4+, 24.22.1+, or 26.12.1+.